Lin owns a bicycle repair shop and wants to learn more about using AI in the business, but she has no training budget and can't commit to a class at a fixed hour.

Anthropic offers a course called AI Fluency for Small Business. It is free, which settles the budget question, and it is on-demand, so Lin can take it when the shop is quiet. The course is available alongside Claude for Small Business, a package of connectors and ready-to-run workflows for tools including Intuit QuickBooks, PayPal and Google Workspace.

The two are separate things with similar names. AI Fluency for Small Business is the course, while Claude for Small Business is the package that a user toggles on in Claude Cowork to run jobs such as planning payroll or closing the month.